The Output.ai plugin for Claude Code includes a SessionStart hook, which, as its name indicates, is tied to the start of a session. The hook auto-loads Output SDK conventions. According to the plugin's Claude marketplace listing, the purpose is that Claude understands the framework before the first prompt is given.